**Reading articles and documentation as plain text with the Claude browser toolset**

Articles, documentation and other pages heavy with text have a suitable action in the browser toolset of the Claude Messages API. It gives back what is visible on the page as plain text and puts priority on article content. No field is required to call it, because its input holds nothing but an optional `tab_id`. The action is `get_page_text`, and its input type is `BrowserGetPageTextInput`. An input with the optional field omitted is an empty object:

```json
{}
```